Applying the HIPAA configuration to Claude Code (local mode) and Cowork (local mode) takes two Cowork options away from a Claude Enterprise organization: Cowork in the cloud and the background task agent called Dispatch. Before that setting is applied, members can use either one, though Anthropic's Business Associate Agreement (BAA) covers neither. In both states, then, Dispatch and Cowork in the cloud have no BAA coverage.